Most of what prompt rewriting can save on a Claude app shows up early. A team migrating from an older model and prompt to a current one, with an eval to hold quality steady, should expect its cheaper prompt variants within the first two passes of edit-and-measure. Those passes are called prompt rounds, and in a cost-reduction search the wins come in rounds 1-2. That expectation comes from benchmark measurements and is worth checking against the app's own eval.